In-house litigation counsel get, by default, a timeline of what happened across a whole dispute, tagged for advocacy use. Its inputs are the case theory and key facts in `matter.md` plus whichever document stores the `## Landscape` heading of CLAUDE.md declares; Google Drive, SharePoint, Gmail, iManage and a CLM are examples. Decisions, holds and reserve memos stay in `history.md`, the internal log, and are left off the timeline on purpose. This is the `--matter` mode of the chronology skill in litigation-legal, a plugin in Anthropic's anthropics/claude-for-legal repository.